**Twelve kinds of error around Claude Managed Agents memories**

Twelve error types share one union in the beta Memories API for Claude Managed Agents memory stores. They cover invalid request, authentication, billing, permission, not found, rate limit, gateway timeout, API and overloaded errors. Added to those are the memory precondition failed error, the memory path conflict error, and `BetaManagedAgentsConflictErrorObject`, whose type is `"conflict_error"` and whose `message` string is optional. The union that gathers all of them is `BetaManagedAgentsErrorObject`.